To learn which option a person picked in a Zoom chat and act on it, an integration handles the selection via webhook and then updates state. That is the last of three steps. It follows the user's choosing an option and submitting it (or triggering an action), which in turn follows the sending of a card with a select/dropdown element. The sequence is the pattern given for dropdown selects with Zoom's Chatbot API in the team-chat skill of the partner-built Zoom plugin for Claude, found on GitHub in anthropics/knowledge-work-plugins.